**My Claude API key is valid, I'm pretty sure, yet I get a 403. I thought a good key was all it took?**

A key also needs permission for the thing you're asking for. A 403 `permission_error` means your API key isn't allowed to use the resource the request specifies. A malformed, revoked or expired key is a different failure, reported as a 401 `authentication_error`. For the 403, open the Claude Console at https://platform.claude.com and review your organization's access and its workspace settings.

There is a second cause to consider if you work in Claude Code or the Claude Agent SDK. In those tools, continuing a conversation from another organization can trigger a 403, so check whether the failing conversation came from a different organization.